**Choosing How a Claude API Application Reaches Outside Information**

A team building a trip-planning assistant has a library of route descriptions and several outside services to draw on. Three choices shape the architecture.

**Who performs retrieval?** In retrieval augmented generation (RAG), information relevant to a query is fetched from an external knowledge base at runtime and handed to the model with the query. The fetching does not have to be done by the model, so the application can retrieve route descriptions before it sends the request. Alternatively, the model can retrieve the data itself when it is given tool use and a retrieval function.

**Is a common standard wanted for the outside services?** Model Context Protocol (MCP) is an open protocol that standardizes how applications provide context to large language models. A USB-C port is the usual comparison: MCP gives AI applications one unified way to attach models to different data sources and tools. With it, an AI system can keep consistent context across interactions and reach external resources in a standardized manner. A team facing several data sources and tools gets one approach for connecting them.

**Does the team need its own MCP client?** The MCP connector removes that work. This Claude API feature lets API users connect to MCP servers directly from the Messages API, which brings MCP-compatible tools and services into the application. It supports features such as tool calling. The connector is available in beta, and the team should record that status in its plan.

| Need | Fit |
|---|---|
| The model fetches route descriptions itself | Tool use with a retrieval function |
| A uniform link to data sources and tools | MCP |
| MCP servers from the Messages API, with no client to build | MCP connector (beta) |